PHP stops with a `TypeError` in a language school's essay-feedback tool. The failing line tries to send a student essay to Claude Platform:

```php
$file = $client->files->upload(file: fopen('essay.txt', 'r')); // TypeError
```

The cause is the argument's type. In the Anthropic PHP SDK, the `file:` argument of the Files API upload method takes one of two things: a `FileParam` object or a string. A raw handle from `fopen()` is neither. `FileParam::fromResource()` turns the handle into an accepted value:

```php
use Anthropic\Core\FileParam;

$file = $client->files->upload(
    file: FileParam::fromResource(fopen('essay.txt', 'r'), contentType: 'text/plain'),
);
```

Replacing the handle with the string `'essay.txt'` would silence the error without fixing anything, because a plain string is uploaded as the file's contents and never opened as a path. `$client->files` needs SDK 0.43.0 or later and no beta header.